**Q: What does the finished escalation document look like when I use the customer-escalation skill from Anthropic's customer-support plugin?**

The skill gives Claude a template for the escalation brief, the document handed to the receiving team. Its header holds a one-line summary, a severity, the target team, the reporter and the date:

```
## ESCALATION: [One-line summary]

**Severity:** [Critical / High / Medium]
**Target team:** [Engineering / Product / Security / Leadership]
**Reported by:** [Your name/team]
**Date:** [Today's date]
```

Severity has three levels: Critical, High and Medium. Seven sections follow in order: Impact, Issue Description, What's Been Tried, Reproduction Steps, Customer Communication, What's Needed, and Supporting Context. The Issue Description is meant to be a clear, concise account of the problem in 3-5 sentences.